**Q: I assumed any organization with an Admin API key could call the Connectors API. Can I list connector roles for our Claude Console organization?**

No. The Connectors API is limited to Claude Enterprise organizations, and that limit covers the List Connector RBAC Roles endpoint (`GET /v1/organizations/connectors/{connector_id}/rbac_roles`), which reports what each RBAC Role grants for one Connector. Claude Platform organizations, meaning those on Claude Console, do not have access to it. A second exclusion applies too: organizations with HIPAA readiness enabled cannot use the Connectors API. For the Claude Enterprise organizations that do qualify, the API is in beta, and every request has to carry the header `anthropic-beta: ce-connectors-2026-09-16`.